A call that belongs to a toolset may begin before the streamed reply is over, but only once that toolset's previous calls have ended; otherwise it is held for the reply. Starting early does not skip approval, because the toolset's `confirm` is consulted ahead of every call. This is how `anthropic.beta.messages.toolRunner()`, the beta tool runner in the Anthropic TypeScript SDK, handles toolsets when you set `stream: true` and `runToolsEagerly: true`.